A graduate student maintains the analysis code for her biology lab and works on it with an AI coding assistant. She wants an arrangement that lasts between sessions and knows her project, and she wants more say over how the assistant behaves.

Both goals appear among the topics of Anthropic's Claude Code webinar series. The series teaches how to build a persistent, project-aware setup using CLAUDE.md, smart prompting and structured workflows. It also teaches how to control Claude's behavior with CLAUDE.md and Hooks. CLAUDE.md therefore shows up twice: once as part of the lasting, project-aware setup, and once, alongside Hooks, as a means of control. She can learn both by signing up for the series, which carries the headline "From manual coding to multi-agent orchestration."